**URL forms for `claude_apps`**

`claude_apps` is the name that brings chat and session tags into a usage or cost report on Claude Platform (beta header `analytics-usage-cost-2026-08-24`). It takes the spot of `claude_project` in both tag forms. A group-by value starts with `tags.` and a filter starts with `tags[`:

```text
group_by[]=tags.claude_apps[cost_code]
tags[claude_apps][cost_code][]=CC-4410
```

The project tag rules for keys and values carry over: values are case-sensitive, keys aren't, and a request can filter by up to 20 tag values in total. A filter's keys and values are in the URL and can show up in request logs.